An engineer is writing a warehouse stock assistant in Go. The stock lookups live on a remote MCP server, a server that hosts tools for a model, and she wants Claude to call them straight from the API. A snippet left by a former colleague uses a beta constant ending in `2025_04_04`, and she is unsure whether to copy it.

She should not, because that older constant is deprecated. The feature she needs is the MCP connector of the Claude Messages API, through which Anthropic connects to the remote server on its side. The connector is in beta and requires the beta flag `mcp-client-2025-11-20`. The Go SDK offers the flag as the typed constant `anthropic.AnthropicBetaMCPClient2025_11_20`.

A teammate working in Python sends the same flag by calling `client.beta.messages.create(...)` with `betas=["mcp-client-2025-11-20"]`.